"Untagged: 40%" reads a library consortium's monthly report, and branch staff insist they labeled everything they could. The report opens each Claude Enterprise cloud session's transcript and counts empty label sets.

In the Compliance API, a remote session's `tags` object is `{}` when nobody tagged it, yet that isn't the only cause. It can also be `{}` in cases such as a session that is in a project, one stored under a customer-managed encryption key, or one whose organization isn't eligible for tags.

The transcript response can't settle the project question, since `claude_project_id` is always `null` in `GET /v1/compliance/apps/sessions/remote/{session_id}/messages`. Look at the session's entry in `GET /v1/compliance/apps/sessions/remote`, which shows whether the session is in a project. Users can tag only sessions that they own outside projects, so the report should count project sessions separately.